**Q: Which key do I need to read a single plugin over the API?**

For Get Plugin (`GET /v1/organizations/plugins/{plugin_id}`), part of the Plugins API for Claude Enterprise organizations, two kinds of credential work. The first is an Admin API key holding either the `read:plugins` scope or the `read:org_audit` scope. The second is a Compliance Access Key with the `read:compliance_org_data` scope.

The second option has a condition attached. `read:compliance_org_data` is honored only while the Compliance API is enabled, so a Compliance Access Key with that scope isn't accepted for this endpoint when the Compliance API is off. The Plugins API isn't available to Claude Platform (Claude Console) organizations or to organizations with HIPAA readiness enabled.